`sign_out`, the Python SDK method for the beta Admin API endpoint `POST /v1/organizations/users/{user_id}/sign_out`, can be called again for the same Claude Enterprise member without risk. A call that finds nothing left to end still gets a 200. If the person gained a session, trusted device, or OAuth token after the first call, the second call ends it.

```python
client = anthropic.Anthropic()

client.beta.organization.users.sign_out("user_01AbCdEfGhIjKlMnOpQrSt")

# Later: ends anything gained since the first call
client.beta.organization.users.sign_out("user_01AbCdEfGhIjKlMnOpQrSt")
```